An ostrich with its head in the sand is the image for researchers who keep to a safe local space, work laterally and postpone confronting the risks that could end a project. Two project shapes are singled out alongside it: one whose high-risk assumption takes over 2 years to read out, called problematic, and one depending on multiple miracles, which should be refined or avoided. These judgments belong to the Risk Assessment and Assumption Analysis skill in Anthropic's Bio-Research plugin, which aims to help users face risk head-on.